**Our app calls Claude through `InvokeModel` on Bedrock and reads a streamed reply. If we switch to Claude Platform on AWS, how much of that request-handling code has to be redone?**

Plan on redoing both the payload layer and the stream reader. InvokeModel and Converse belong to Claude on Amazon Bedrock (`bedrock-runtime`), which has its own request and response shapes. Claude Platform on AWS, the Anthropic-operated service reached through your AWS account, exposes the Claude API instead, so the code that builds requests and the code that parses responses both have to be rewritten for the Messages API format.

Streaming changes as well. `bedrock-runtime` delivers streamed output as AWS EventStream, while Claude Platform on AWS sends SSE (server-sent events), identical to the format the Claude API uses. Your EventStream reader needs replacing with one that handles SSE.